# Worked example: one MCP Registry listing for many tenants

ACME Analytics runs a remote Model Context Protocol (MCP) server with a different hostname for each tenant. The company wants a single definition in the MCP Registry (currently in preview) to cover all of those endpoints. URL template variables handle this multi-tenant case: a placeholder in `{curly_braces}` inside the `url` stands for a value that the user supplies.

The endpoint goes into the `remotes` array of `server.json` with its `type` and `url`. A `variables` object within the same entry, keyed by variable name, describes the placeholder:

```json
"remotes": [
  {
    "type": "streamable-http",
    "url": "https://{tenant_id}.analytics.example.com/mcp",
    "variables": {
      "tenant_id": {
        "description": "Your tenant identifier (e.g., 'us-cell1', 'emea-cell1')",
        "isRequired": true
      }
    }
  }
]
```

A user who configures the server enters a `tenant_id`. Given `us-cell1`, the template resolves to `https://us-cell1.analytics.example.com/mcp`. As with any remote server in the Registry, the server MUST be publicly accessible at its specified URL.

A second server, `com.example/multi-region-mcp`, has three known regions and puts its variable in the URL path. Variables support more than `description` and `isRequired`, including `default`, `choices` and `isSecret`, and this entry uses two of those additions:

```json
{
  "type": "streamable-http",
  "url": "https://api.example.com/{region}/mcp",
  "variables": {
    "region": {
      "description": "Deployment region",
      "isRequired": true,
      "choices": ["us-east-1", "eu-west-1", "ap-southeast-1"],
      "default": "us-east-1"
    }
  }
}
```

Here `choices` lists the three regions, and `default` names `us-east-1`.